**Claude models with preserved thinking: editing cached content mid-conversation**

Claude models with preserved thinking place a limit on a common prompt caching habit in the Messages API, which is updating one part of the prompt between requests. A request that edits earlier content, for example by swapping the RAG documents held in a cached system block, can get a 400 error when it also sends thinking blocks back. While a conversation is underway on those models, the earlier content should stay as it is, and the change should be sent in a new message.